**The request ladder in a self-managed message thread**

Message threads are a beta feature of the Claude Messages API that store a conversation on the server for a short time. The SDKs offer a thread helper, but it is optional. An ordinary `create` call works if every request includes the `thread` field and lists `message-threads-2026-08-12` in `betas`; over cURL, that value goes in the `anthropic-beta` header. The application then takes on two jobs: keeping the full conversation and replaying it when the server cannot continue the thread.

A Python `send()` function that does this can be read as a ladder with three rungs. It starts with `reply = None` and descends only while `reply` is still empty.

The top rung is the continue request, which sends just the new messages. It is attempted when threading is on and a previous response id is known.

The middle rung is the create request: the entire conversation with `thread={"type": "create"}`. It serves the opening turn and also every replay, and the request is built the same way in both situations. Only the client's state separates them. After a successful create, `replayed = previous_id is not None` is `False` for an opening turn and `True` when an earlier thread was replaced. Any successful continue resets `replayed` to `False`.

The bottom rung is for a conversation that cannot use a thread at all:

```python
reply = client.beta.messages.create(
    model="claude-opus-5-6", max_tokens=16000, cache_control={"type": "ephemeral"},
    system=SYSTEM,
    messages=history + new_messages,
)
```

Here `SYSTEM` is the system prompt, `history` is the application's stored conversation and `new_messages` is the current turn. The call has neither `thread` nor `betas`, and it uploads the complete conversation each time it runs.